A podcast-notes service appends every refresh token it receives to a list and uses the first one. After a listener logs in a second time, refreshes begin to fail. The cause lies in how Sign in with Claude (beta) treats a repeat sign-in from a user who already has a sign-in connection, the lasting link between the app and their Claude account. For sign-ins asking only for sign-in scopes, there are two cases:

- With offline access (the approval that lets the app keep its access), the connection keeps its ID and takes the new scopes, and the earlier tokens end.
- Without offline access, the connection and its tokens don't change.

The service was sending a token that the second sign-in had ended. It should overwrite the stored value each time and keep only the listener's newest refresh token.